Because open work is treated as a person's own working record and not as plant configuration, Claude for Manufacturing lets a skill update the Open work page without an approval gate, although each workflow keeps the gates it already has. An update touches a single block or entry, preserves all other blocks and files byte for byte, and is followed by saving the page within that turn. To delete an entry the skill passes `--remove`. The tool for these edits is the `put` command:

```
python3 -I <this skill's folder>/../../shared/scripts/plant_setup.py put --block "<block>" --entry <reference or event id> --text-file <file holding the new text> [--company "<company>"] --by <skill>
```